**Q: My `confirm` returns nothing for harmless actions like screenshots, assuming silence means OK. Now they're refused. Why?**

Silence is a refusal. In the Anthropic TypeScript SDK's beta browser toolset (`browser_toolset_20260801`), `confirm` is a `(ctx) => boolean` consulted before every call, and only `true` approves. Any other answer refuses, as does an exception; throw `ToolError` if you want to word the refusal yourself. With `confirm` unset, nothing is asked.

Return `true` explicitly for members you don't gate:

```ts
import type { BetaConfirmContext } from '@anthropic-ai/sdk/helpers/beta/toolsets';

export async function confirm(ctx: BetaConfirmContext): Promise<boolean> {
  if (!['javascript_exec', 'file_upload'].includes(ctx.member)) return true;
  return askUser(`Allow ${ctx.member}?`); // askUser is how you ask a person
}
```

A real prompt should also show the page and the input, with invisible characters escaped.